**Q: I have a pile of new vendors to onboard. That means contracts, our tracker spreadsheet, and a web form in the procurement portal for each one. Can any Claude product handle all of that, or do I need separate tools?**

Cowork, a workspace in Claude, fits this job because Claude works across your local files and your browser in one session. It reads the vendor tracker, contract templates and vendor documents from a folder you choose. From those it can generate contracts such as NDAs (non-disclosure agreements) and MSAs (master service agreements) and add each vendor's details to the tracker spreadsheet. For the portal, it fills the intake forms through Claude in Chrome, which Cowork uses for browser work. Local files are reached through the Claude Desktop app while it's open.